facebook-ads-budget-bidding is a skill in Facebook Ads Optimizer - Automations.app, a plugin available in the Claude marketplace. It reviews four aspects of Meta Ads spending: spend pacing, cost targets, delivery constraints and proposed reallocations. The skill only reviews; its listing states that it makes no account or budget changes.